A reviewer assigned to examine a patch in the Claude Security plugin for Claude Code gets some of its instructions by reference. Its dispatch, meaning the assignment handed to it, names a separate file, and that file is treated as belonging to the dispatch. The file is titled "The patch review's brief", and its path within the plugin is `skills/claude-security/specs/patch-review-brief.md`. The plugin itself sits under `plugins/claude-security` in the anthropics/claude-plugins-official repository.